Priya, a financial advisor, runs her outreach through FINNY and already spends much of her day working in Claude. She wonders whether she can ask about her account in ordinary sentences from inside that same conversation.

The Claude marketplace lists a connector named FINNY for this purpose. Its listing sums it up as "Your FINNY campaigns, website visitor tracking, and prospect uploads in Claude." The connector is meant for people who already use FINNY, and it lets them work with their FINNY account by asking in plain language. To set it up, Priya opens the FINNY listing in the marketplace and selects "Add to Claude." After that she can type requests about her campaigns or her prospect uploads in her own words, such as asking which campaigns she has or how a recent upload is going.